**Can Claude move a Slack conversation into a fresh thread without us starting over?**

Yes. Claude Tag, which is Claude working in Slack, has a `!fork` command that continues a thread's conversation in a new Slack thread. A command is `@Claude` followed immediately by an exact word starting with `!`, and it runs a fixed action instead of a normal turn.

Two conditions apply to where you send it. You run `!fork` from inside a thread that Claude is already part of, and that thread has to be in a public channel. Follow the command with a prompt, which is required:

```text
@Claude !fork list the remaining steps for the release
```

Claude then picks the conversation up in the new thread.